**Q: Odd behavior: my agent didn't know about a skill at first, then used it after opening files in one package's folder. Is that expected?**

Yes, if that skill lives in a `.claude/skills` directory inside the package instead of at the repository root. Claude Managed Agents (beta) announces skills at session start only from the root `.claude/skills` directory of a mounted GitHub repository. A `.claude/skills` folder elsewhere, such as in a package subdirectory, is left out of that announcement, but its skills can still surface when the agent reads files under that subtree. To have the agent receive the skill from the start of a session, place it at `.claude/skills/<skill-name>/SKILL.md` at the root.